**Q: I'm new to Anthropic's financial-services repo. Does the Pitch Agent come with any guidance on how its PowerPoint slides should look?**

Yes. In the GitHub repository anthropics/financial-services, the Pitch Agent plugin has a pitch-deck skill, and that skill includes a reference file named `formatting-standards.md`. Its path is `plugins/agent-plugins/pitch-agent/skills/pitch-deck/reference/formatting-standards.md`. The file holds general PowerPoint formatting guidance for creating pitch decks, covering topics such as layout, text formatting, tables and charts. It describes its contents as "best practices that should be adapted to the specific template being used," so the guidance is meant to be fitted to whichever template a deck is built on.